A developer who prefers Python or JavaScript, or who works with CloudFormation or SAM, has to ask Claude for that choice, because without such a request the defaults apply: TypeScript and CDK. This is how the AWS Serverless plugin from the Claude plugin marketplace is set up, and its listing puts the instruction as "just ask."